After an organization deploys `managed-mcp.json` to take control of MCP servers, Claude Code users lose the built-in Claude in Chrome server in terminal sessions. That block is the default behavior. An administrator who wants Claude in Chrome to keep working next to the managed servers can lift it on Claude Code v2.1.282 or later by switching one Boolean from its default of `false` to `true` in the device's managed settings. The key is `allowClaudeInChromeWithManagedMcp`, shown here in `managed-settings.json`:

```json
{
  "allowClaudeInChromeWithManagedMcp": true
}
```